A piano-rental company tracks tunings and deliveries through an internal Model Context Protocol (MCP) server. Its developer expects to design a translation layer before an agent can be told about those tools.

Claude Managed Agents (beta) needs very little translation. Each MCP tool becomes an entry of `"type": "custom"`, with `name`, `description` and `inputSchema` mapping one to one onto `name`, `description` and `input_schema`. In Python:

```python
from typing import Any, cast
from anthropic.types.beta import BetaManagedAgentsCustomToolParams
from mcp import types

def to_custom_tool(tool: types.Tool) -> BetaManagedAgentsCustomToolParams:
    return {
        "type": "custom",
        "name": tool.name,
        "description": tool.description or tool.name,
        "input_schema": cast(Any, tool.inputSchema),
    }
```

A tool without a description falls back to its name, and the cast passes the schema through unchanged. This converter sets no `permission_policy`, so add one to each tool; custom tools otherwise default to `always_allow`.